# Design Note: Keeping a Shared Templates Folder Unchanged in Claude Desktop

**Context.** An Enterprise plan team wants Claude to read a shared templates folder without editing it. The team has Macs and Windows PCs and will use the Claude Desktop controls in Organization settings (beta), which need Claude Desktop 4.29.0 or later.

**Base layer.** In Organization settings > Capabilities, the owner chooses "Allow only the folders on the list" and marks the templates folder "Read only." A computer follows the list for its own operating system, so the folder goes on both the macOS and Windows lists. SSH sessions inherit the list of the computer where they begin.

**The gap.** "Read only" binds Claude's file tools and nothing more. In the Code tab, commands, MCP servers and hooks remain able to alter the templates folder and to reach other folders.

**Narrowing the MCP route.** Two choices in Organization settings > Plugins > Connectors reduce what runs locally:

- With "Allow local MCP servers" off, local MCP servers added by users don't start.
- With "Block all desktop extensions" chosen, the local servers that extensions run are stopped too. The first switch doesn't stop them, so this design needs both.

**Cost.** Blocking extensions is total: installed ones stop working and none can be installed, so anyone who relies on one loses it.

**Remaining exposure.** Neither switch is about commands or hooks, and the "Read only" mark doesn't restrain them in the Code tab. The mark also doesn't apply over SSH to Windows, so the team can't count on it for those sessions.